A `manual` marketplace is the only place where a Plugin takes version uploads through the Claude Plugins API. Create Plugin Version (`POST /v1/organizations/plugins/{plugin_id}/versions`) therefore applies only to Plugins in such a marketplace. A Plugin that is synchronized from a repository receives its versions from that repository. The Plugins API is limited to Claude Enterprise organizations without HIPAA readiness enabled.